# Choosing a Quick-Start Path in the Zoom Team Chat Skill

The partner-built Zoom plugin in the anthropics/knowledge-work-plugins GitHub repository includes a reference skill named `build-zoom-team-chat-app`. It offers two quick-start paths, and the choice depends on who should appear as the sender of a message.

**Should messages come from a user account?** Take Path 1, the Team Chat API, which covers user-level messaging and authenticates with User OAuth (`authorization_code`).

**Should an interactive bot send rich messages?** Take Path 2, the Chatbot API, which sends as a bot identity and authenticates with Client Credentials (`client_credentials`).

| Step | Path 1: Team Chat API | Path 2: Chatbot API |
|---|---|---|
| 1 | Confirm the Team Chat API is right | Confirm the Chatbot API is right |
| 2 | Get credentials through environment setup | Get credentials, including the Bot JID (JIDs are identifiers) |
| 3 | Implement OAuth authentication | Understand webhook events |
| 4 | Send a first message | Build a first bot |
| 5 | None; the path has four steps | Create rich messages with message cards |

**Does the app need interactive features?** The skill files four of them under the Chatbot API:

- button actions, which handle button clicks
- form submissions, which process form data
- slash commands, which are custom commands
- dropdown selects, which serve as channel or member pickers

A project that needs any of these points toward Path 2.

Both paths open with the same document, the API Selection Guide (`concepts/api-selection.md`). The skill warns that the two integration types are not interchangeable: choosing the wrong one early leaves auth, scopes and endpoints mismatched, and the implementation fails.